**Q: Our vault firewall denies traffic by default. Do I have to open it to everyone for Claude's CMEK to work?**

No. An Azure Key Vault that holds a customer-managed encryption key (CMEK) for Claude can keep `networkAcls.defaultAction` at `"Deny"`, provided that Anthropic's outbound IP addresses are listed in `ipRules`. The other accepted value is `"Allow"`.

One network setting has no alternative: `publicNetworkAccess` must be `"Enabled"`, because private endpoints aren't supported for CMEK.

With a `"Deny"` default, mind where you work from. The `az keyvault key` commands in the setup, such as `az keyvault key create`, must be run from an address that the vault allows.